# Worked example: routing Create Invite errors by code

An operations team wraps the Claude API endpoint `POST /v1/organizations/invites` in a shell script and saves each response to `response.json`. The endpoint puts its specific error code at `error.details.error_code`, so the script branches on that value. General HTTP errors are also possible and fall to the default branch.

```bash
code=$(jq -r '.error.details.error_code // empty' response.json)
case "$code" in
  cannot_invite_emails_with_unverified_domains)
    echo "Domain is not verified for the parent organization" ;;
  email_domain_not_allowed)
    echo "Allowed domain list is empty or lacks this domain" ;;
  rbac_group_grants_owner_access|rbac_group_owner_access_unconfirmed)
    echo "Use the organization's admin settings in Claude" ;;
  *) cat response.json ;;
esac
```

All four named codes arrive with status 400. The endpoint's only specific code with another status is `sandbox_egress_restricted`, at 403.

**Case 1.** An address's domain is not among the parent organization's verified domains. The first branch runs.

**Case 2.** The organization restricts invites to an allowed list of domains, and the list does not include this one. The second branch runs, as it would if the list were empty.

**Case 3.** The request names an RBAC (role-based access control) group with an attached role that grants owner access. The API refuses, because it will not add members to that group (directly or by invite), remove them, or delete the group.

**Case 4.** The API could not finish checking whether a requested group grants owner access, so it made no change. A retry of the same request will not help, and the script prints the same advice as in case 3.